**Q: Session calls made by Claude Code's telemetry mod? Full list, please.**

Claude Code's `telemetry` mod, the built-in plugin that sends first-party analytics rows, makes nine session calls on `$`, the interface its hooks work through. They are `session.authorize`, `session.identity`, `session.id`, `session.model`, `session.surfaces`, `session.cwd`, `session.repo`, `session.version` and `session.machine`. Two deserve a note. From `session.identity` the mod reads the `kind` alone. From `session.machine` it learns the system, the kernel and the hardware, along with which package managers and runtimes are on the PATH. The credential for each batch of rows comes from `$.session.authorize()`, resolved anew per batch.